**Must I enable Data Access logs to track key changes?**

*Setting up logging for Claude Models on Google Cloud (Anthropic managed). I gather nearly everything lands in Data Access logs. Same for encryption key operations?*

Encryption keys are an exception. Data Access is the audit log type for most routes, but Google Cloud records the encryption key routes in Admin Activity audit logs instead. That applies to the create, get, list, update and delete routes for your organization's key registrations:

```
/v1/organizations/external_keys
/v1/organizations/external_keys/{external_key_id}
```

To find out about calls to those routes, look in Admin Activity. The `GET` routes are recorded there as well as the ones that change a registration.